**Q: My support agent's conversations top out around 30K tokens. Can I set Claude API compaction to kick in at 20K?**

Not with the server-side trigger. Compaction (the `compact_20260112` edit, used with the `compact-2026-01-12` beta) summarizes older turns when the conversation passes a threshold measured in input tokens. That threshold defaults to 150K and has a floor of 50K, so 20K is below the minimum, and a 30K conversation would never reach even the lowest setting.

Those numbers make server-side compaction most useful for long-horizon agent loops, such as computer use or deep research, where the history grows large. For shorter conversations, look at the on-demand form of compaction (beta), where you request the summary yourself, or at a client-side rolling buffer, where your own code decides what survives and when.